# How to Write a Hookify Rule for Dangerous Shell Commands

These steps follow the writing-hookify-rules skill of Anthropic's hookify plugin, where a rule is a markdown file whose YAML frontmatter says what to watch for.

**1. Name the rule.** The required `name` is a unique identifier. Write it in kebab-case (lowercase words joined by hyphens), make it descriptive and action-oriented, and begin with a verb such as warn, prevent, block, require or check. `warn-dangerous-rm` and `block-console-log` both qualify.

**2. Switch it on.** The required `enabled` field is a boolean. With `true` the rule is active. With `false` it won't trigger, so you can turn it off later without deleting it.

**3. Write the pattern.** In a simple single-condition rule, `pattern` is a regex in Python syntax. For `event: bash` it is matched against the command, and for file events it is matched against `new_text`. The skill groups common bash patterns as follows:

- Dangerous commands: `rm\s+-rf`, `dd\s+if=`, `mkfs`
- Privilege escalation: `sudo\s+`, `su\s+`
- Permission issues: `chmod\s+777`, `chown\s+root`

Several can be joined with `|`, as in `sudo\s+|rm\s+-rf|chmod\s+777`.

**4. Choose the action.** The optional `action` field is `warn` or `block`. `warn` shows the message and lets the operation proceed. `block` prevents the operation (PreToolUse) or stops the session (Stop events). Leaving the field out gives `warn`.

The finished rule:

```markdown
---
name: warn-dangerous-rm
enabled: true
event: bash
action: warn
pattern: rm\s+-rf
---

Dangerous command detected!
```